`ai-citation-tracker` is one of the skills in Atlan's Claude marketplace plugin "AEO Skills: AI Visibility Audit and Reports". It tracks whether ChatGPT, Claude, Perplexity, Gemini and AI Overviews cite the user's site or name the user's brand. It also reports who they cite instead. A request such as "are my pages cited in AI search" is the kind it is meant for.